An auditor who wants to know whether records carry appropriate codes, or a CDI (Clinical Documentation Improvement) specialist checking whether documentation is specific enough, can do that review in Claude by asking questions about diagnosis and procedure codes. Claude answers from the 2026 edition of ICD-10-CM and ICD-10-PCS, which it reaches through a remote connector. That integration is the ICD-10 connector, listed as ICD-10 Codes in the connectors directory, and this kind of review is its Clinical Documentation Improvement and Audit use case.